**Why there is no `input_schema` to write for shell commands**

Developers setting up shell access in the Claude API have no input fields to describe and no way to change them. Supported models such as `claude-opus-5-6` already carry the schema for the tool's inputs, `command` and `restart`, as part of the model, and that built-in schema is fixed. An `input_schema` is simply left out of the request, as this Python SDK argument to `client.messages.create` shows:

```python
tools=[{"type": "bash_20250124", "name": "bash"}]
```

The term for this property of the bash tool is schema-less.